A success rate of 91-96% was reported by Anthropic, in a customer case study, for an AI agent carrying out complex product builds that span databases through App Store deployment. Success was judged by how often generations completed, by agent self-reports and by in-product user feedback. The agent in question belongs to Anything, a startup that helps people build apps without writing code, and it runs on Claude and the Claude Agent SDK.